Lifecycle rules do the deleting in a Google Cloud Storage bucket that serves as customer-owned storage for Enterprise Frontier Safeguards (EFS, in beta). The rules belong to your bucket, and they remove each object of Sealed Safety Data after the object is 28 days old. Don't change those rules; the 28-day deletion stays as it is.